**Tests that assumed a fixed position in the reply**

A brewery's stock assistant talks to two remote servers, one for kegs and one for ingredients. Its test suite checks the first item of each reply, and those tests turned red once the team adopted `mcp-client-2026-09-15`.

With the Claude API's MCP connector (beta), which calls remote Model Context Protocol (MCP) servers from the Messages API, this is expected. Under either header that supports pinned tool lists, `mcp-client-2026-09-15` or `mcp-client-2026-11-21`, a response opens with an `mcp_tool_listing` block for each server that the API asked for its tools while producing that response. Asking both brewery servers gives two such blocks, and a server that wasn't asked contributes none. Position is therefore unreliable.

Replace any read of `content[0]` with a check on each block's `type`. In Python, with `response` returned by `client.beta.messages.create`:

```python
listings = [b for b in response.content if b.type == "mcp_tool_listing"]
results = [b for b in response.content if b.type == "mcp_tool_result"]
```